**Suppose my Managed Agents agent calls the same custom tool twice. How does Claude's side know which of my results belongs to which call? (Go SDK)**

Each result points at one specific call through `CustomToolUseID`. In Claude Managed Agents, a request to run your custom tool reaches you as an `agent.custom_tool_use` event, and that event's ID is the value you copy into the field. An example value is `"sevt_abc123"`. For two calls, answer each with the ID of its own event.

```go
OfUserCustomToolResult: &anthropic.BetaManagedAgentsUserCustomToolResultEventParams{
    CustomToolUseID: "sevt_abc123", // ID of the agent.custom_tool_use event
    Content: []anthropic.BetaManagedAgentsUserCustomToolResultEventParamsContentUnion{{
        OfText: &anthropic.BetaManagedAgentsTextBlockParam{Text: "All 42 tests passed."},
    }},
},
```

Check `evaluated_permission` per call as well: an `ask` is confirmed before the tool runs, and a `deny` gets no run and no result.